**Q: What do OpenShell's sandbox decision logs look like in the openshell-policy quickstart?**

In the openshell-policy reference (`managed-agents/self-hosted-sandboxes/openshell-policy` in the anthropics/claude-quickstarts repository), each Claude Managed Agents session's tools run in an NVIDIA OpenShell sandbox. Every sandbox's supervisor streams its decisions to the gateway as OCSF events, written in OpenShell's one-line shorthand:

```
NET:OPEN [INFO] ALLOWED /usr/bin/curl(58) -> example.com:443 [policy:curl_example_com_get engine:opa]
HTTP:GET [INFO] ALLOWED GET http://example.com/ [policy:curl_example_com_get engine:l7]
```

The first line records a connection: the binary with its process id, then the host and port. The second records an HTTP request and its URL. Both end in a bracketed token that names the policy rule (`curl_example_com_get`) and the engine (`opa` or `l7`).